The detach operation of the Claude Tag API (beta, Claude Enterprise organizations only) removes one attachment of a Bundle, which is a named set of access such as connectors, repositories, plugins, credentials, and domains. It leaves the Bundle's other attachments in place. If the same Bundle is also attached to the channel's Slack workspace, Claude keeps the access in that channel through the workspace attachment, so taking it back needs a further detach. Sessions that are already running might also keep the Bundle's plugins and instructions.